A container name that begins with `cma-sandbox-` belongs to a sandbox container in the self-hosted Claude Managed Agents Docker Compose stack, the development setup that runs on one machine. A session's tool calls execute inside such a container. You can see the name by sending the agent this chat message:

```text
Run `hostname` with the bash tool and tell me the output.
```

The hostname in the reply is the container's name, so the prefix shows that a sandbox ran the command and your own machine did not.